**Troubleshooting: a Claude Code skill never triggers**

A skill in Claude Code is a `SKILL.md` file of instructions. Its YAML frontmatter holds a `description` that Claude matches against requests. When Claude ignores a skill you expected it to use, work through these checks in order.

1. Read the description and confirm that it includes the keywords users would naturally say.
2. Ask Claude `What skills are available?` and verify that the skill appears.
3. Rephrase your request so that it sits closer to the description's wording.
4. If the skill is user-invocable, type `/skill-name` to invoke it directly.
5. If Claude Code doesn't recognize `/skill-name` either, check whether it refused the skill's name.

**The slash command works, but Claude never picks the skill itself.** One possible cause is malformed frontmatter. When the YAML doesn't parse, Claude Code still loads the skill body, but with empty metadata. `/skill-name` keeps working, while Claude has no `description` to match against. Run Claude Code with `--debug` to see the parse error.

**You want to check a whole folder at once.** On Claude Code v2.1.233 or later, `claude plugin validate` accepts a skills directory and finds the `SKILL.md` files whose frontmatter doesn't parse:

```bash
# project skills
claude plugin validate .claude/skills

# personal skills
claude plugin validate ~/.claude/skills
```